`terraform import` is one of two ways to recover after losing the Terraform state of an Enterprise Frontier Safeguards (beta) customer-owned storage setup on Amazon S3. The other is restoring the state. Until you do one of them, the next apply fails at the bucket. The setup file has no backend block, so Terraform keeps its state in the folder where you applied it. Preserve that whole folder, including these:

```text
terraform.tfstate
.terraform/
.terraform.lock.hcl
```